**Worked Example: Sorting a Vague Launch Request with Presentations & Slides Design - Automations.app**

Suppose a product manager is told, "We need slides about the launch." The request does not say who will see the slides or what they are for. This hypothetical case can be matched to skills in Presentations & Slides Design - Automations.app, a Claude marketplace plugin, using what its listing says about each one.

The request is rough, and `presentation-brief` is the skill described for that situation. It converts a rough presentation request into a decision-ready brief that states audience, purpose, context, deck type, output format and scope.

The deck type then points to one of two skills. If the slides must show whether the release is ready, `product-roadmap-deck` fits. The listing says it creates product strategy, roadmap and release-readiness slides, and that they include dependencies, milestones, tradeoffs and honest commitments.

If the slides must instead present the launch campaign, `marketing-strategy-deck` fits. According to the listing, it produces actionable presentations on marketing strategy and campaigns, and it grounds them in the audience, the objectives, the choice of channels and measurement.

Other needs may come up as the manager works on the deck, and the listing's list of topics shows what else the plugin says it covers. Besides marketing strategy, that list includes story structure, slide layouts, typography, visual systems, charts, accessible design, investor and sales decks, research, speaking notes, redesign and export QA. A manager who needs a chart or notes to speak from would find both subjects within that stated coverage.